A bookshop owner rewrites one line of a drafted email before approving it. He would like that change to be remembered, along with his reason for it.

In Anthropic's Small Business plugin, the shared file `voice-profile.md` records the owner's writing voice and treats every owner edit as a signal. It tells Claude to ask what the change was about and to record it, so that a correction made once never needs making twice.

Changes are appended to the profile's Updated line and do not overwrite it, which keeps the reasoning visible. The file illustrates this with its sample owner, Ray:

```
Updated: 2026-08-14 — cut "Just following up" from follow-ups. Ray: "sounds
         like I'm nagging." Replaced with a specific reason each time.
```

An entry for the bookshop owner would follow the same pattern, with the date, the change and his explanation.